Adding to a cart, changing a price or restocking in Claude Commerce Agents requires the id of one specific item, so a parent record with `options` will not do, although pause, promotion and content edits may name that parent. The anthropics/commerce-agents repository calls the parent a family and an option-free product plain. The record listed in the family's details, with its own id, price and stock, one value per option in `option_values` and the family's id in `variant_of`, is a variant:

```text
{"product_id": "V-1", "price": 24.0,
 "in_stock": true, "option_values": {"size": "S"},
 "variant_of": "P-88"}
```